The LSEG plugin's listing in the Claude marketplace describes a division of labor: "Claude handles the orchestration; LSEG provides the institutional-grade content." It gives four example uses. Users can build DCF (discounted cash flow) models with live yield curves, draft morning notes with real-time news, rebalance portfolios with current cross-asset pricing, and analyse deals with actual financing economics.